**I thought `sendCommand` in the Zoom Video SDK for Windows could only target one person at a time, so I'd have to loop over everyone to broadcast. True?**

No loop is needed. According to the Windows command channel example in the Zoom plugin of Anthropic's knowledge-work-plugins repository, `sendCommand(user, cmd)` on `IZoomVideoSDKCmdChannel` (the interface for sending custom messages between participants) delivers to the user you pass, and delivers to all participants when `user` is NULL. Either way it returns a `ZoomVideoSDKErrors` value, which the example compares with `ZoomVideoSDKErrors_Success`. Its broadcast call, where `m_cmdChannel` is the `IZoomVideoSDKCmdChannel*` and `command` is a `std::wstring`, looks like this:

```cpp
ZoomVideoSDKErrors err = m_cmdChannel->sendCommand(nullptr, command.c_str());
```